**I'm new to this. In the Claude desktop app I see a card for the cloud browser in my chat, but how do I actually get the browser itself up?**

Select the side panel icon from that card. You can confirm it's the right one by its tooltip, which reads "Open browser in side panel." This is how the cloud browser opens on both desktop and web, whether the card is in a chat or a task.

With the browser open, you can select "Take control" to use it yourself. Be aware that Claude can see what you enter, and closing the panel returns control to Claude. The cloud browser runs on Anthropic's servers and is rolling out gradually in beta on Pro, Max, and Ultra plans.